**Paycor WISE Assistant: controls on responses and actions**

Paycor WISE Assistant in Claude shapes what it returns and what it can do according to each user's standing in Paycor. Its responses and its available actions reflect the user's Paycor account and role, their permissions, the company configuration, and the services that are enabled. The plugin's marketplace listing presents this under the heading "Maintain appropriate controls."